Every time he measures his Claude-powered crossword clue generator, a puzzle-app developer unstages generated files by hand before committing. Last week he missed some, and hundreds of transcripts landed in the repository.

The `/claude-api build-eval` workflow, which builds an eval (input examples, a runner and a grader), settles this in its recommended commit. Four patterns go into `.gitignore`:

```gitignore
**/traces/
report.html
state.json
trajectory/
```

These keep derived and bulk output out of version control. The `traces/` directories hold the transcripts, and `report.html` can be regenerated by running the claude-api skill's report builder with `node` against `.claude/hillclimb/<flow>/`. With the patterns in place, he stages the runner, inputs, grader and `.claude/hillclimb/<flow>/` without sorting files manually. A separate commit option does include `traces/`, for cases where the transcripts are evidence wanted in the repo.